Single-cell work often calls for correcting batch effects and integrating data (scVI/scANVI), transferring labels or mapping to a reference (scANVI/scArches), or deconvolving spatial transcriptomics (DestVI). Other projects involve RNA velocity (veloVI), ATAC-seq (PeakVI), multi-modal CITE-seq (totalVI) or multiome data that pairs RNA with ATAC (MultiVI). All of these needs fall to one skill in Anthropic's Bio-Research plugin, the scvi-tools skill. Its scope extends further, to learning latent representations of single-cell data and to any other single-cell method based on deep learning.